A backend developer at a recipe app sends long, repeated prompts to Claude and suspects that caching is not behaving as he expects. So far he has compared request logs line by line to work out why, and his team's rule against beta features kept him from trying anything else.

Cache diagnostics is the feature to look at, and the rule no longer blocks it. The Anthropic CLI (`ant`) first supported cache diagnostics as a beta in version 1.8.0 (2026-05-13). Version 1.36.0, released on 2026-09-28, recorded it as generally available, with `diagnostics` on both MessageCreateParams, the request parameters, and Message, the response. He should update to 1.36.0 or later and work with `diagnostics` on those two types. The same version also added the `between_tools` thinking type.